Which Claude Tag commands work in a channel shared with another company through Slack Connect depends on who sends them. Your organization's members have five to put after `@Claude`: `!fast`, `!restart`, `!unmute`, `!mute` and `!help`. Commands beyond those have no effect in such a channel. A person from the other company has a single command available:

```
@Claude !help
```